**My Claude Managed Agents analyst starts each run by pip-installing pandas. Can I have it there already?**

Declare the packages in the environment, which is a reusable container spec. Every session that uses it starts with those packages preinstalled, so the agent can skip `pip install` and begin analyzing. With the Python SDK:

```python
from anthropic import Anthropic

client = Anthropic()
env = client.beta.environments.create(
    name="cookbook-data-analyst-env",
    config={
        "type": "cloud",
        "networking": {"type": "unrestricted"},
        "packages": {
            "type": "packages",
            "pip": ["pandas", "plotly"],
        },
    },
)
```

Look at the `networking` value before you reuse this. `unrestricted` lets the agent reach anywhere on the internet, so a production environment should use a host allowlist in its place.